`adapter.load(path) -> dict` is the only contract that a hillclimb adapter has to meet. An adapter is the component that reads an eval run's data and returns state for the renderer, which produces `report.html`. The function takes a path and returns a dict following the hillclimb state schema (v2). The renderer has no opinion about where that data came from.

```
adapter.load(path) -> dict
```